Proven domains are domains that your organization has shown it controls through a DNS TXT record. For a Linked billing app (Claude Platform OAuth, beta) in testing, the Claude Console checks for them only when you publish. While the status is **In review**, the homepage and every redirect URI that isn't local must already be on them. Otherwise the Console refuses the change and doesn't ask you to prove a domain, so a move to an unproven domain has to wait until the review ends.